**Claude Setup (`Claude Setup.exe`)**

Claude Setup, with the file name `Claude Setup.exe`, is the Windows download of Claude Desktop on claude.com/download. It is an interactive installer for a single device. On managed Windows devices in a Claude Desktop on third-party (3P) deployment, where the app uses third-party inference, administrators should deploy the `.msix` package or the offline installer and tell users not to run Claude Setup. If no administrator approves the installation, Claude Setup can offer the legacy `.exe` install. That install has no virtual machine, which limits what Claude can do in tasks, where it works with files and tools on the device.